`WorkspaceId` holds the workspace ID for two beta platform clients in the Anthropic C# SDK, and it sits in a different place for each. On `AnthropicAwsClient`, the client for Claude Platform on AWS, it is set directly on the client. For `AnthropicGoogleCloudClient`, the client for Claude Models on Google Cloud (Anthropic managed), it belongs on an optional `GoogleCloudClientOptions` value. Each client also accepts an environment variable instead: `ANTHROPIC_AWS_WORKSPACE_ID` for the AWS client and `ANTHROPIC_GOOGLE_CLOUD_WORKSPACE_ID` for the Google Cloud client.